**Models supported by Claude for Outlook on third-party platforms**

Claude for Outlook, when deployed on a third-party platform (Amazon Bedrock, Google Cloud Vertex AI, Microsoft Foundry, or an LLM gateway), supports Claude Opus 4.7 and later and Claude Sonnet 5 and later. Earlier model generations are not available on the Outlook surface. The model ID matters too: if the organization's connection doesn't offer one of the supported models under an ID that Outlook accepts, messages in Outlook can fail.